One-way NDAs are appropriate in some situations, so an agreement where only one side discloses information should not trigger an instant RED rating, the bucket that halts the process, or an early exit. When the team's playbook says nothing about unilateral NDAs in the relevant context, Claude is meant to ask a short questionnaire and put the outcome in front of a person. This handling is specified in the mutuality check of the nda-review skill, in Anthropic's commercial-legal plugin.